The Introhive MCP Server is described in its Claude marketplace listing as purpose-built for professional services firms. According to Introhive's listing, the server gives Claude real-time access to a firm's collective relationship network, meaning the relationships held across the firm as a whole. The server is offered through the Introhive plugin page on claude.com, under the tagline "Power your AI with firm-wide relationship intelligence."